# Self-test: configuring a roster in Claude Managed Agents

Each exercise concerns multiagent sessions in Claude Managed Agents (beta; the SDK sets the `managed-agents-2026-04-01` header on `client.beta.agents.*` and `client.beta.sessions.*` calls). The *coordinator* is the agent that delegates, and the *roster* is the set of agents declared for it to delegate to.

**Exercise 1.** A developer wants a translation coordinator to use a French worker and a German worker. Which place holds the roster: (a) a parameter of `sessions.create()`, (b) entries in `tools[]`, or (c) the agent's `multiagent` field?

*Answer: (c).* `multiagent` is a top-level field of the agent, and the roster does not belong in either of the other two places.

**Exercise 2.** The same developer now needs a Spanish worker as well. Put the steps in order: start a session, update the coordinator.

*Answer:* Update the coordinator agent's `multiagent` field first. Then start a session that references that coordinator. The roster change is made on the agent, not in the session request.

**Exercise 3.** The update from Exercise 2 fails validation. The Spanish worker was copied from another coordinator and still has `multiagent` set, though with `workflows: {"type": "disabled"}`, the value that turns dynamic workflows off. Why is it rejected?

*Answer:* An agent that has its own `multiagent` field set cannot be placed on a roster. Disabling workflows on it makes no difference.

**Exercise 4.** Would the request succeed if the worker used the other `multiagent` type, or if the coordinator were created fresh instead of updated?

*Answer:* No to both. The rule covers either `multiagent` type, and it fails create and update requests alike. The roster needs a Spanish worker without `multiagent` set.